The Zoom Meeting SDK for Windows can hand an application the raw picture data of a screen share. According to the screen share raw data capture example in the partner-built Zoom plugin, kept in Anthropic's knowledge-work-plugins GitHub repository, the SDK delivers this data as YUV420 frames from participants who are sharing their screen. YUV420 is a frame format with one luminance plane (Y) and two smaller chrominance planes (U and V). Each frame reaches the application through this callback:

```cpp
virtual void onRawDataFrameReceived(ZOOMSDK::YUVRawDataI420* data) override;
```